**I thought only server-side `ping` was dropped from MCP. My client can still ping for health checks, yes?**

SEP-2575, the Model Context Protocol proposal created 2025-06-18, removes `ping` in both directions. Server-to-client ping goes because servers can no longer send requests independently. Client-to-server ping goes because any normal RPC call already shows that the server is alive. For connection health, the proposal points to transport-layer mechanisms as the more appropriate tools: HTTP keep-alives, SSE comments, and STDIO process status. SEP-2575 is kept as a historical record of the design as accepted, which means the current MCP specification is what you should treat as authoritative.